**Which note to look for when a duplicate plugin's hooks are skipped in Claude Code**

The wording Claude Code uses for skipped hooks depends on their kind. If a plugin lost its `hooks/hooks.json` hooks to a same-named plugin from another marketplace, look under `/plugin` **Errors** for a note starting with `Its hooks.json hooks do not run`. If the thing it lost is a hooks module, the opening words are `Its hooks module does not load`. Both notes need Claude Code v2.1.296 or later.